**Q: The Automox MCP server for Claude has tools for searching devices and updating them in batches, correct?**

Correct. The Claude marketplace listing for the official Automox MCP server includes `advanced_device_search` and `batch_update_devices`, together with `delete_device`. For groups, it shows `create_server_group` and `check_group_exclusion_status`. Two further tools in this area are `create_saved_search` and `create_zone`. These seven are a small part of the 133 MCP tools that the server exposes, and devices and groups are two of the 18 domains that those tools span. The server is packaged as a Claude Desktop Extension and connects Claude to your Automox environment.